**Razorpay plugin: settlement tools**

The Razorpay plugin for Claude has five settlement tools. Its marketplace listing says that users can query settlements and generate settlement reconciliation reports. Two of the tool names refer to settlements, two to instant settlements and one to "recon" details, as the full group shows.

```
fetch_settlement_with_id
fetch_all_settlements
fetch_instant_settlement_with_id
fetch_all_instant_settlements
fetch_settlement_recon_details
```